Omar leads a two-person startup and wants Claude set up on his GitHub project. He is wary of any setup command that might alter the repository before he has agreed to it.

Claude Code 2.1.327 added a confirmation before `/install-github-app` changes a repository. Omar runs the command in Claude Code and is asked to confirm ahead of the change:

```
/install-github-app
```

The release also reworked the steps along the way. The repository, secret and API key steps now use the standard list and keys. Messages are shorter, there is a spinner, and errors are clearer. If Omar followed a walkthrough written for an earlier version, those three steps may look different from its description.